**Worked Examples: Three Misleading Numbers from the `/validate-data` Skill**

The `/validate-data` skill in the data plugin of Anthropic's knowledge-work-plugins repository illustrates several pitfalls with small made-up figures. Each case below shows a result and what is wrong with it.

**Average of averages.** Group A has 100 users with average revenue of $50. Group B has 10 users with average revenue of $200. Averaging the two averages gives ($50 + $200) / 2 = $125, which is wrong. The weighted average is (100*$50 + 10*$200) / 110 = $63.64, which is right. The simple version fails because the groups differ in size. The skill's rule is to always aggregate from raw data and never average pre-aggregated averages.

**Incomplete period comparison.** An analyst reports, "January revenue is $500K vs. December's $800K," but January isn't over yet, so a partial period is being set against a full one. The same error appears in "This week's signups are down" when the count is taken on Wednesday and compared with a full prior week. The remedy is to filter to complete periods, or to compare the same day of the month or the same number of days.

**Join explosion.** A table holds 1,000 rows, and a join returns 3,500:

```sql
-- Check row count before and after join
SELECT COUNT(*) FROM table_a;  -- 1,000
SELECT COUNT(*) FROM table_a a JOIN table_b b ON a.id = b.a_id;  -- 3,500 (uh oh)
```

The skill describes this pitfall as a many-to-many join silently multiplying rows, so that counts and sums come out inflated. Running the count on both sides of the join exposes it, and a higher second number is the cue to investigate whether the relationship is really 1:1 or 1:many.